# Comparison: Employment Topics That Vary by Jurisdiction

The second step of the `policy-drafting` skill, part of the employment-legal plugin in Anthropic's anthropics/claude-for-legal repository, is a jurisdictional scan. For every state or country in the company's footprint (the places where it has employees), Claude is instructed to ask whether that jurisdiction has a specific rule on the policy's topic. A topic without jurisdictional variance, with dress code as the skill's example, lets Claude skip the step.

The skill lists seven common topics where rules differ and describes each as follows.

| Topic | How it varies, according to the skill |
|---|---|
| Paid leave | State mandates in CA, NY, CO, WA and elsewhere set different accrual rates, uses and carryover. |
| Parental leave | State programs such as CA PFL and NY PFL layer on top of FMLA. |
| Meal and rest breaks | California is the outlier, with penalty pay, and most states have minimal rules. |
| Expense reimbursement | California requires it, and most states don't. |
| Pay transparency | A growing list of states requires pay ranges in job postings. |
| Non-competes | They are unenforceable in some states, and the hiring-review skill covers them. |
| Final pay | Timing varies widely. |

The entries fall into different patterns. On breaks and expense reimbursement the skill singles out California against most other states. For the two kinds of leave it names several states with their own mandates or programs. Pay transparency is the entry it describes as still growing, and non-competes are the entry for which it refers Claude to another skill in the plugin.